Some conversations in a manufacturer's nightly archive stop halfway, and the job logs no error. The loop asks for 100 messages at a time and quits as soon as a response holds fewer than 100. It reads from the Compliance API's remote session messages endpoint (`/v1/compliance/apps/sessions/remote/{session_id}/messages`), which serves transcripts of remote Claude sessions to Claude Enterprise organizations.

The stopping rule is the bug. A page from this endpoint can end early when the response reaches its size limit, so a page with fewer messages than `limit` may have more behind it. Counting messages cannot reveal the end of a transcript. The loop should check the `next_page` field in each response, continue with the `page` parameter while `next_page` has a value, and stop only when `next_page` is `null`.